`low` effort on Claude Haiku 5.5 is the cheapest and fastest level of the effort parameter, which controls how many tokens Claude spends on a response. It fits chat, short tool tasks and simple requests sent in high volume. The level has a known weakness with long agent prompts: there, Claude Haiku 5.5 at `low` is more likely to skip a search, stop early or skip a check. In the Messages API, the level is set with `output_config.effort`.